Rule R2 in the English language arts reference of Anthropic's `k12-lesson-differentiation` skill includes the requirement that "Engagement must be preserved at the Below tier." Below, At and Above are the skill's tiers for students below, at and above proficiency level. Claude is told not to assign richer texts or prompts to At and Above while giving drill-like work to Below. Every tier works with the same text and the same essential question, "with different supports, not different tasks."